An administrator looking for a switch in Claude for Government that turns on tenant allowlisting will not find one, because none is needed. Enforcement begins as soon as the agency's network proxy starts adding the list of allowed tenants to requests, and traffic that takes another route is left untouched. What triggers the behavior is a single request header, `Anthropic-Allowed-Tenant-Ids`, and its presence alone activates the feature known as tenant restrictions.